**An encryption error that an update doesn't hide**

Luis, a backend engineer, already runs Claude Code v2.1.282, so he is surprised when this message stops his session:

```text
API Error: 400 ... Invalid `encrypted_stdout` in `encrypted_code_execution_result` block
```

The field holds the encrypted output of a hosted code execution program that read web search results, and the Claude API can't decrypt it. Claude Code automatically retries the three web search decryption errors (`encrypted_content`, `encrypted_index` and `Failed to decrypt web search result content`), but the `encrypted_stdout` wording has no such recovery and still reaches the user.

Luis has two ways forward. He can run `/rewind` to step back to a checkpoint before the turn that added the content, or he can run `/clear` to start a conversation that doesn't carry it. The same two commands apply when a web search decryption error persists. Behind a proxy or gateway, he also reports the error to its operator.